A risk analyst at a small asset manager was asked on a Monday to estimate how much the firm's portfolio could lose in a bad week, to explain where last month's gains came from, and to check how the numbers would hold up in a market shock. She already worked in Claude and wondered whether one add-on covered all three requests.

Pyvar Market Risk is a plugin listed in the Claude marketplace on claude.com, and its listing offers 71 market-risk functions. They cover VaR (value at risk), ES (Expected Shortfall), stress, Greeks, P&L (profit and loss) attribution, backtesting, GARCH and FRTB SA/IMA. Her loss estimate falls under VaR and ES, her question about gains under P&L attribution, and her shock scenario under stress. The plugin's page is at https://claude.com/marketplace/plugins/pyvar-market-risk and carries an "Add to Claude" link.